**A complete `client.messages.create` call over custom chunks (Anthropic Python SDK)**

`client.messages.create` returns a cited answer over developer-defined chunks when the user message's `content` holds two items: a custom content `document` block with citations enabled, then a text block with the request. This example uses `claude-opus-5-6` and `max_tokens=1024`, and all active models support citations.

```python
client = anthropic.Anthropic()

response = client.messages.create(
    model="claude-opus-5-6",
    max_tokens=1024,
    messages=[
        {
            "role": "user",
            "content": [
                {
                    "type": "document",
                    "source": {
                        "type": "content",
                        "content": [
                            {"type": "text", "text": "First chunk"},
                            {"type": "text", "text": "Second chunk"},
                        ],
                    },
                    "title": "Document Title",
                    "context": "Context about the document that will not be cited from",
                    "citations": {"enabled": True},
                },
                {"type": "text", "text": "Summarize this document."},
            ],
        }
    ],
)
print(response)
```